**How to move Claude Platform traffic to a different CMEK key**

Customer-managed encryption keys (CMEK) let you protect Claude data with a key held in your own key management service (KMS). A workspace that has a key can't switch to another or go back to having none, so a change of key on Claude Platform means a change of workspace.

1. **Create a new workspace.** It can use a different key, or no key if you want to stop using CMEK for this traffic.
2. **Pick the data retention setting first.** If the new workspace will have a key, remember that attaching it on Claude Platform locks the workspace's data retention setting.
3. **Attach the new key,** if you are using one.
4. **Move your traffic** to the new workspace.
5. **Keep the old key in your KMS while its data matters.** Anthropic has no copy of it. If you delete the key, schedule it for deletion or destroy its key material, Anthropic can't recover what it protected.

Expect the old key's record to remain in the Claude Console. The **Delete encryption key** action works only when no workspace uses the key, and an archived workspace still counts. For a key that does qualify, deleting the record can't be undone.

These steps apply to Claude Platform only. A Claude Enterprise organization has no way to change keys or stop using CMEK within the organization.